A startup's part-time CFO notices that one wallet has about thirty incoming token transfers and asks whether those should be merged into a summary line as well. The tres-rollup-rules skill, part of the TRES Finance plugin for Claude Code, gives a rule of thumb: groups under about 50 sub-transactions are rarely worth a rule. A rollup rule consolidates repetitive sub-transactions into one entry per day or month, and a group here is one combination of wallet, asset key, platform and direction. The size comes from the `count` alias in the skill's discovery query, which runs with `excludeRollups: true` so already-consolidated entries aren't counted. With thirty transfers, this group falls under the threshold. The figure is approximate, and the skill says "rarely", not never.